**Q: Front-end question. Now that Claude Sonnet 5.6 sends me thinking text, should I group it all at the top and put the answer underneath?**

Keep the original sequence instead. Once `display` is set in the thinking configuration (`"summarized"`, or `"updates"` with the `thinking-display-updates-2026-08-18` beta header), render `text` blocks and non-empty `thinking` blocks in the order they arrive. With the Python SDK, one pass over the content does it:

```python
for block in response.content:
    if block.type == "text":
        ...  # render the text
    elif block.type == "thinking":
        ...  # render only if it isn't empty
```

Skipping empty `thinking` blocks applies to rendering only. In tool-use loops they still go back to the API unchanged. You can also ask Claude Sonnet 5.6 for progress updates, its notes between tool calls, in your prompt.